Ten breakout rooms can cost ten calls or one batch call in the Zoom Windows Meeting SDK. Looping over `creator->CreateBreakoutRoom(roomNames[i])`, where `creator` is the `IBOCreator` helper, is the slow way, according to the Zoom plugin in the knowledge-work-plugins repository from Anthropic. The fast way adds the ten names to a transaction and commits it once. The plugin's guide advises batching wherever possible, since performance is the specific reason for Level 4 helpers such as `IBatchCreateBOHelper`.

```cpp
IBatchCreateBOHelper* batch = creator->GetBatchCreateBOHelper();
batch->CreateBOTransactionBegin();
for (int i = 0; i < 10; i++) {
    batch->AddNewBoToList(roomNames[i]);
}
batch->CreateBoTransactionCommit();
```